The Zoom plugin's granular OAuth scopes reference, in anthropics/knowledge-work-plugins, gives two forms of each scope for six Zoom Events endpoint groups: Attendee Actions, Co Editors, Emails, Event Access, Events and Exhibitors. The first form is a base scope, and the second is the same string with `:admin` appended. The Get an event endpoint shows the pairing:

```
zoom_events:read:event
zoom_events:read:event:admin
```